**`claude_code_security_scan_schedule_updated` and `claude_code_security_scan_schedule_deleted`**

These two activity types in the Compliance API feed, `GET /v1/compliance/activities`, cover recurring scan schedules for Claude Code Security projects. `claude_code_security_scan_schedule_updated` means a schedule was set or replaced for a project, and it carries `cadence` (a string) and `scan_project_id`. `claude_code_security_scan_schedule_deleted` means a project's schedule was deleted. It carries `scan_project_id` and has no `cadence` field.